Changing the workspace that sends the requests gets around a missing authorization for a Claude model that requires data retention under Legacy ZDR (Zero Data Retention). One destination is a workspace on Anthropic-managed storage, at the price of Anthropic storing encrypted copies of prompts and responses. The other destination, where Anthropic doesn't retain the prompts and responses of Messages API requests, is a workspace on Enterprise Frontier Safeguards (EFS), which is in beta.